`unset ANTHROPIC_API_KEY` is a required part of an admin session with Claude's `ant` CLI. As long as that variable is set, the SDK and the CLI authenticate with the key and not with the token.

```bash
unset ANTHROPIC_API_KEY
export ANTHROPIC_AUTH_TOKEN=$(ant auth print-credentials \
  --profile admin --access-token)
```

After these commands, run once you have signed in under the `admin` profile, every call from the SDK or `ant` in that shell carries the exported token, no matter which profile is active.